# How to report a vulnerability in anthropics/k12-teacher-skills

The GitHub repository anthropics/k12-teacher-skills holds the source code and evaluation framework for the agent skills included with Claude for Teachers. Anthropic maintains it, and the repository's SECURITY.md file sets out what a person who finds a security flaw should do.

**Step 1: Validate the finding.** The policy's request covers "any validated vulnerability" in the project's functionality, so a researcher should confirm the issue before reporting it.

**Step 2: Look up the bounty guidelines.** Anthropic's Bug Bounty Program Guidelines are not written out in SECURITY.md itself. The file says they are defined on Anthropic's HackerOne program page:

https://hackerone.com/anthropic

**Step 3: Send the report through HackerOne.** Anthropic's security program is managed on HackerOne, and the policy asks that validated vulnerabilities go through the HackerOne submission form:

https://hackerone.com/4f1f16ba-10d3-4d09-9ecc-c721aad90f24/embedded_submissions/new

The two addresses do different jobs. The short one, ending in `/anthropic`, leads to the program page with the guidelines. The long one, ending in `/embedded_submissions/new`, is the form that takes a report.

**What Anthropic says about this work.** The policy opens by thanking readers for helping keep the project, and the systems it interacts with, secure. It goes on to state that "the security of our systems and user data is Anthropic's top priority." Anthropic also says there that it appreciates security researchers who act in good faith when they identify and report potential vulnerabilities.